**`/mcp enable <name>` in Claude Code**

`/mcp enable <name>` is the command that Claude Code 2.1.6 named as the replacement for @-mentioning MCP servers. That release, dated January 13, 2026, removed the ability to enable or disable an MCP server with an @-mention. The server's name takes the place of `<name>`.

```
/mcp enable <name>
```